**I set `max_wait_seconds` on the wait tool, so I figured the Claude API would time out a hung async job for me after Claude ends its turn. True?**

No. `max_wait_seconds` covers a single call to the wait tool, and the API only tells Claude the value without enforcing it. When Claude ends its turn (`stop_reason` of `end_turn`) while an async call is running, meaning a custom tool call that you answered with `"status": "running"`, there's no wait call at all.

The limit for that period is yours to set. Make it longer than your slowest tool takes: if that tool needs 5 minutes, wait more than 5 minutes. When the limit passes, end the calls that are still running.